Reasoning can vanish from a Claude API conversation in two ways, and a preserved-thinking migration report keeps them apart. If the application rewrote something it had already sent, for instance by truncating history on Claude Sonnet 5.5, the edit gets a row among the causes found. If the conversation instead reached a model unable to read its thinking, the report says which conversations and turns were hit and recommends how to route them. That second case is `model_binding_mismatch`, and its section is "Reasoning lost by routing".